Unedited questions keep slipping into a trivia app. Claude generates them in bulk, and a pipeline is supposed to remove duplicates and format them. Impatient writers instead open the Console, download the raw output and paste it straight into the game. The developer's workaround so far is a reminder in team chat.

Claude Platform has a control for this. The questions come from the Message Batches API, which processes Messages requests asynchronously, and downloading batch results in the Console can be disabled. The restriction can be applied at two scopes: at the organization level, or on a per-workspace basis.

Batches are isolated within the Workspace that created them, so the narrower scope fits here. The team disables Console downloads for the workspace that runs question generation and leaves its experiments workspace as it is.